Month-end reconciliation at a climbing-gym chain compares the Claude bill with a figure that the membership chatbot's developer pulled from the API, and the two don't match. The developer wonders which field to trust.

Neither field of `GET /v1/organizations/analytics/cost`, in the beta Usage and Cost Analytics API, is the billed amount. `amount` is cost after discounts and before credits. `list_amount` is the list price. Both arrive as decimal strings in cents, so a value of `"12500"` means $125 and should be parsed as a decimal and divided by 100 for display.

Credits are one reason for a gap, and later changes are another, because even a closed month can be revised. The books should take the billed number from the invoice, while the endpoint serves for breakdowns by `model`, `workspace_id` or `api_key_id`.